A returning client has a new renewal, and the solo practitioner handling it would like to reuse the short name she gave last year's finished engagement.

In the product-legal plugin of Anthropic's `anthropics/claude-for-legal` repository, the `matter-workspace` skill calls that short name a slug. Slugs are lowercase with hyphens, as in `acme-msa-2026`, `zenith-renewal` or `vendor-xyz-nda`.

Suppose she runs this while a closed matter already has the name:

```
/product-legal:matter-workspace new zenith-renewal
```

The skill tells Claude to confirm first that the slug is not already present in `matters/<slug>/` (open matters) or `matters/_archived/<slug>/` (closed ones). Since hers is reused, Claude is to ask her to pick a different slug. Should a slug end up in both the archived and active sets, the archived one is preserved under `_archived/<slug>/`.